A chat front end that posts to a Claude Managed Agents session and then watches its events arrive uses two AWS IAM permissions on Claude Platform on AWS.

```text
POST /v1/sessions/{id}/events          UpdateSession
GET  /v1/sessions/{id}/events          GetSession
GET  /v1/sessions/{id}/events/stream   GetSession
```

With read permission alone it could list and stream but not send; with write permission alone it could send but neither list nor stream. Its policy therefore needs `UpdateSession` and `GetSession` together.